Someone preparing a seat-based Claude Enterprise organization for the Spend Limits API may open https://claude.ai/admin-settings/usage and find a switch reading "Enable extra usage" when they expected "Turn on usage credits". Both wordings mark the same control in Organization settings. If the switch won't turn on for them, the people to ask are their Anthropic account team, an organization owner or the primary owner. This control is the usage credits toggle that seat-based plans are required to enable.